`ZoomMtg.isSupportVirtualBackground` checks whether virtual backgrounds are supported in the Zoom Meeting SDK for Web. The Zoom plugin's troubleshooting guide, in Anthropic's knowledge-work-plugins repository, recommends it for a virtual background option that is missing or grayed out, which can result from SharedArrayBuffer being unavailable, an unsupported browser (Safari, iOS, Android) or hardware limitations.

```javascript
// Check support first
ZoomMtg.isSupportVirtualBackground({
  success: (data) => {
    if (data.result.isSupport) {
      // VB supported
    } else {
      console.log('VB not supported:', data.result.reason);
    }
  }
});
```